**How to get from a chatbot to a first workflow with Claude for Small Business**

Claude for Small Business is a Claude Cowork plugin that connects Claude to the tools a small business already uses. The steps below follow Anthropic's recommendation and what Lina Ochman, its Head of U.S. SMB, reported on September 10, 2026 from the Claude SMB Tour workshops.

1. **Install the plugin.** Claude for Small Business is available on any plan.

2. **Ask Claude to onboard you.** Anthropic suggests this request: "help me get onboarded onto the small business plug-in."

3. **Expect setup to be the hard part.** Ochman said many tour attendees found getting started with Claude Cowork harder than anything else, because putting AI and agents to work inside Microsoft 365, PayPal, Intuit QuickBooks and similar tools is a new way of working.

4. **Implement one workflow.** Her examples were automating payroll and building a virtual chief-of-staff. She described the impact as near instant once Cowork was set up and the first workflow was in place.

5. **Practice with help nearby if you can.** On the tour, time at the keyboard with someone close by to help was what closed the gap in AI fluency, meaning the ability to understand and use AI well. Owners who finished a first workflow felt empowered to keep building and to deploy production agents. Ochman wrote that most needed only a few hours of guided practice to move past the chatbot and run multi-step tasks.

Attendee feedback supports the last step. In 635 exit surveys, the guided build session was the highlight cited most often, and more of it was the most common request. Nearly two-thirds of attendees asked for hands-on implementation help after the workshop.